**Message batches versus Claude Managed Agents when URL media is off**

Message batches and Claude Managed Agents react differently once an admin turns off **Allow images and PDFs by URL** in the Claude Console. In a batch, any request holding a `url`-sourced image or PDF ends with an `errored` result. A Managed Agents session does not stop; the agent proceeds minus that file, even when the file arrived before the setting went off. Switching the setting back on restores nothing that was dropped, so the file must be delivered again in a new message.